While building an MCP client that reacts to GitHub pushes, Tomás assumes the server will hand back a signing key once he subscribes. He is designing a step that copies that key over to his receiving endpoint afterwards.

That step is unnecessary under the MCP Events Extension (SEP-3415, created 2026-10-05, status Final). For webhook delivery, where the server POSTs signed events to a callback URL, the client supplies the secret itself as `delivery.secret` in the `events/subscribe` request. The secret is REQUIRED, and it is per subscription, so Tomás sends one with each subscription he registers.

The design avoids two problems. Server-generated per-subscription secrets have a write-back race after subscribe, which is what his copying step would run into. Per-endpoint secrets need an out-of-band registration step before they can be used.